**A mentoring conversation about schemas and tools in the Claude API**

*Junior:* I keep seeing JSON schemas in two places. Are structured outputs and strict tool use the same thing?

*Mentor:* They govern different text. Structured outputs apply to Claude's response, which follows the JSON schema you give. Strict tool use, in the Messages API, applies to what Claude passes into a tool, and those inputs follow the tool's JSON Schema.

*Junior:* Writing the response schema by hand feels redundant when I have a class for it.

*Mentor:* Then use the typed structured output helpers in the SDKs. They build the schema from your type, and they parse Claude's response into the same type.

*Junior:* My interface shows tool input as it's produced. Does strictness affect that?

*Mentor:* It can. Fine-grained tool streaming sends the input to your client while Claude writes it, and the server doesn't buffer or check the JSON first. With models later than Claude 5.5, though, a strict tool's input can show up in bigger pieces, or in one piece.

*Junior:* Last thing: my data-cleaning bot needs to run things. Which Messages API tool?

*Mentor:* That depends on the job. The code execution tool gives Claude a sandboxed container for Python and Bash code. The bash tool has Claude request shell commands, and they run in a session that remembers its state from one command to the next. If the bot just has to open a text file, create one or change a few lines, the Anthropic-defined text editor tool covers that.